**Q: I already hooked up Claude Academy in Claude on the web. I assume Cowork is separate and needs its own install?**

It doesn't. Claude Cowork uses the same connectors as Claude on the web and desktop. Connect the Claude Academy connector once under Customize → Connectors and it is available in Cowork sessions. Since you have already connected it, Claude can search and read Academy's courses, tutorials, and use cases in Cowork with no further setup. Someone starting from scratch would open Customize → Connectors, choose Discover, find Claude Academy, and click Connect. On Team and Enterprise plans, an organization owner or admin may need to enable it for the organization first.